An A/B test at a poetry-feedback site sends half of its traffic to a second Claude model, using the same request body. That body sets `thinking.type` to `enabled` and gives a fixed token allowance. The original half runs fine, while every request in the new half gets a 400 `invalid_request_error`:

```text
"thinking.type.enabled" is not supported for this model. Use "thinking.type.adaptive" and "output_config.effort" to control thinking behavior.
```

The second model has no extended thinking, the deprecated Claude API setting built on `budget_tokens`. Trying a different budget won't help, because the model rejects the `enabled` type itself. Requests for that model must be migrated from `budget_tokens` to adaptive thinking and effort: set `thinking.type` to `adaptive` and control thinking behavior with `output_config.effort`.